Omar is about to hand thousands of documents to a group of reviewers, and the rules for sorting them exist only in his head. He is setting up Anthropic's litigation-legal plugin from claude-for-legal and reaches the questions on document review.

In Part D of the firm-associate path, the `/cold-start-interview` skill first has Claude ask whether he has a privilege-log format, a chronology format or a review-protocol document to paste or point to. If he says no, Claude asks one at a time about the eDiscovery platform (Everlaw, Relativity, DISCO, Aurora), the review protocol (coding categories and who makes privilege calls), the privilege log format, and key custodians and date range. If he uploaded no priv-log or chronology format, Claude offers to write his review protocol and priv-log format up as a standalone reference he can share with the review team.